**Development workflow in the anthropics/financial-services CLAUDE.md**

The CLAUDE.md file of anthropics/financial-services, Anthropic's repository of Claude Cowork plugins and Claude Managed Agent templates for financial services, sets out a short development workflow. Contributors edit the markdown files directly, and the changes take effect immediately. They then test commands using the slash-command syntax:

```
/plugin:command-name
```